# How to prepare a headless Claude Code job using the 2.1.89 and 2.1.90 changes

A headless session is one started with `claude -p` (print mode) and not at the interactive prompt. Two Claude Code releases dated April 1, 2026 changed how such jobs start, pause and show up afterwards.

**Step 1: decide whether to wait for MCP servers.** MCP (Model Context Protocol) servers connect when the job starts. Version 2.1.89 added an environment variable for `-p` mode that skipped the connection wait entirely:

```bash
MCP_CONNECTION_NONBLOCKING=true claude -p "Summarize the open TODO comments"
```

The same version capped connections to servers given through `--mcp-config` at 5 seconds, where startup had earlier blocked on the slowest server.

**Step 2: add a pause point.** `PreToolUse` hooks gained a `"defer"` permission decision in 2.1.89. It let a headless session pause at a tool call. Resuming with `-p --resume` made the hook evaluate that call again.

**Step 3: keep hook output short, or expect a file.** As of 2.1.89, hook output longer than 10,000 characters was no longer injected directly into context. Claude Code saved it to disk and supplied the file path together with a 2,000-character preview. A hook with a long report therefore does well to print its most important lines within a short output.

**Step 4: do not look for the job in the picker.** Version 2.1.90 changed the `--resume` picker so that it stopped listing sessions created by `claude -p` or by SDK invocations. A headless run missing from that list reflected this change.